**Runbook: moving self-hosted Claude Managed Agents alerts to a different SMTP server**

Use these steps on Docker Compose when the SMTP server behind your risk detection alerts is being replaced.

1. **Change the host.** Edit `mail.host` in the settings file and give the full hostname of the new SMTP server. Its certificate must match that value, so compare the two before continuing.

2. **Decide on sign-in.** If the new server requires it, update `mail.username` and its password in the same change. If it doesn't, delete `username` from the file and also remove the old password. A leftover password with no username is as harmful as the reverse: the server can't send email, and in some cases it doesn't start.

3. **Put the password in the environment.** `mail.password` is environment only, unlike the other email settings, which stay in the settings file on both Docker Compose and Kubernetes. Add it to `.env` in single quotes:

   ```text
   CMA_MAIL__PASSWORD='your-password'
   ```

4. **Review the addresses.** Both `mail.from` and `mail.recipients` are required. Alerts come from the first, and every alert goes to each address in the second.

5. **Restart.** Run `docker compose up -d --force-recreate cma-server` from a terminal with no `ANTHROPIC_`, `CMA_`, `SSL_CERT_` or proxy variables set, using the `COMPOSE_FILE` value or `-f` options that started the stack. A check that is running fails when you restart.

6. **Test each recipient.** Substitute the address, and use `linux_arm64` on an Arm host:

   ```bash
   docker compose exec cma-server /opt/cma-server/bin/linux_amd64/cma-server check-mail \
     -config /etc/cma-server/config.yaml -to user@example.com
   ```

   The output says whether the SMTP server accepted the message.